**Adding a fourth argument so a traced Ruby request names its conversation**

A basic Claude API request through the Anthropic Ruby SDK passes `model`, `max_tokens` and `messages` to `client.messages.create`. To have OpenTelemetry tracing associate that one call with a conversation, keep those three arguments as they are and append a fourth that holds the ID.

```ruby
client.messages.create(
  model: "claude-opus-5-6",
  max_tokens: 1024,
  messages: [{role: "user", content: "Summarize this thread"}],
  request_options: {open_telemetry: {conversation_id: "conv_42"}}
)
```

That fourth argument is `request_options:`, and the path within it runs through `open_telemetry:` to `conversation_id`.